After saving an edit to a product FAQ, a junior developer at an online bookshop sees `"content": null` in the response and fears that he wiped the document.

The null comes from the response view. The Claude API's Update a Memory endpoint (beta, memory stores) defaults to `view=basic`, and a memory object returned under `view=basic` has `content` set to `null`. Passing the query parameter `view=full` includes the text.

He does not need the text to check what happened. Two fields are always set on a memory object: `content_size_bytes` and `content_sha256`. They let a client detect changes without fetching the content. He compares the returned `content_sha256` with the hash he had before the edit to see that the FAQ changed, and looks at `content_size_bytes` to confirm the size of what is stored.